**Q: Which tools does the Omega Point connector actually expose to Claude? It advertises a lot of analytics, so I'm curious how long the list is.**

The list is short. The Omega Point connector for Claude exposes five tools:

- `describe_tool`
- `list_tools`
- `list_write_tools`
- `run_tool`
- `run_write_tool`

None of the five is named after a specific analytic such as Brinson attribution, the stock move explainer or security screening, although Omega Point lists all of those among the connector's capabilities. Two of the tool names contain the word "write": `list_write_tools` and `run_write_tool`. The remaining three are `describe_tool`, `list_tools` and `run_tool`.